To keep a chess-coaching agent's opening notes available, a developer has sketched a cron job that copies a folder into and out of the agent's container. Claude Managed Agents (beta) already covers this with `memory_store` resources, which Anthropic stores and makes available in the session's sandbox. How a store arrives depends on the environment type.

In a `cloud` environment, where Anthropic runs the container, Anthropic mounts the store as a live FUSE mount at `/mnt/memory/<name>/`. In a `self_hosted` environment, where tools run on the developer's infrastructure, the Python, TypeScript or Go `EnvironmentWorker` downloads each store to `/mnt/memory/<store-name>/` and syncs it on an interval, so the directory is a working copy. The `ant` CLI worker mounts nothing, and self-hosted sessions on Claude Platform on AWS or Claude Models on Google Cloud (Anthropic managed) can't use stores.